An app built on the Zoom Video SDK for Web can find out whether the current session supports cloud recording before attempting to start one. The check is a call on the recording client, made without `await`, and a false answer indicates that the session does not have cloud recording enabled.

```javascript
const recordingClient = client.getRecordingClient();
const canRecord = recordingClient.canStartRecording();
```

The Zoom plugin's cloud recording guide uses `recordingClient.canStartRecording()` for this capability check.